**Decision guide: cloud or self-hosted environment in Claude Managed Agents**

A Managed Agents environment (beta `managed-agents-2026-04-01`) is the configuration that a session refers to by `environment_id`. Its `config.type` decides where the agent's tools run.

*Choose `type: "cloud"` when Anthropic should run the container.* Scaling, container lifecycle and work orchestration are handled for you. Outbound access is set through the `networking` block, which goes inside `config`. In TypeScript:

```ts
const env = await client.beta.environments.create({
  name: "my_env",
  config: {
    type: "cloud",
    networking: { type: "limited", allow_package_managers: true, allow_mcp_servers: true },
  },
});
```

*Choose `config: {type: "self_hosted"}` when tool execution should happen in your own infrastructure.* Three things follow from that choice:

- **The work is split.** Anthropic still runs the agent loop. What moves to you is execution: `bash` commands, file operations and code run in a container under your control, connected through a worker that polls outbound.
- **Egress is yours.** The `networking` block has no role in a self-hosted environment, since you decide what the container can reach.
- **Resources differ.** Mounting `file` and `github_repository` resources does not work the same way as in the cloud, and neither do memory stores. Memory stores are the `type: "memory_store"` resources that give an agent persistent memory across sessions, up to 8 on one session.

The deciding question is who operates the sandbox. Self-hosting does not move the agent loop onto your machines, so it is not the option for a team that wants to run the loop itself. It fits a team that wants commands and file changes to take place in a container it controls.